**The component that connects to megascenes.com**

A connection to megascenes.com is provided by a component called Megascenes Background Remover. It is packaged with one other component, `background-remover`, for a total of two. Together they make up the listed contents of Background Remover, the Claude marketplace plugin that puts the subject of a photo or image on a transparent PNG.